**Briefing: Fonts and Preview Reliability in the pptx Skill**

**The problem.** Two different programs draw a deck that Claude makes with the pptx skill from anthropics/skills. The user's PowerPoint renders the font names written into the .pptx file. The skill's visual QA, the check of rendered slides, goes through LibreOffice, which substitutes any font it doesn't have. Some substitutes have different widths, so the preview can show text overflowing, or fitting, when the real deck will not.

**Safe fonts.** Seven fonts render true-to-width in QA and also ship with Office: Arial, Calibri, Cambria, Times New Roman, Courier New, Bookman Old Style and Century Schoolbook. The skill assigns them to body text and to anything where fit matters. A serif header in Cambria, Bookman Old Style or Century Schoolbook over a sans body in Calibri or Arial adds personality at zero QA risk.

**QA-unreliable fonts.** Georgia, Trebuchet MS, Impact, Arial Black, Garamond, Consolas and Palatino Linotype get substitutes of different widths, so overflow checks on them can be wrong. Calibri Light belongs in the same group because its substitution varies by environment. These fonts are fine for titles and accents when given slack.

**User requests.** When a user asks for a font outside the safe list, Claude is told to use it where the user asked, size those containers with about 10% extra slack, and not trust QA text-fit on those elements.

**Aptos.** Office's post-2023 default font is one the skill says never to default to. It has no metric-compatible substitute in the QA environment and is missing from older Office installs, which makes it unreliable on both ends.